A Claude skill (written instructions that Claude opens when a job matches them) can be tested in two ways: on something of your own, or on a made-up example. The second option suits anyone with nothing to share. In a new chat, send a prompt like this, filling in the skill's name:

```
Make up a realistic input for my [name of your skill] skill and show it to me. Then use the skill on it.
```

The prompt asks Claude to display the invented input and then apply the skill to it.